**Timeout vs. other connection failure, Claude API, Python. And how do I see the root cause?**

The Anthropic Python SDK raises `APITimeoutError` for a request that times out. It's a subclass of `APIConnectionError`, the class for failures to reach the API, so list the timeout handler first or the broader one will catch timeouts as well. The underlying exception behind an `APIConnectionError` is held in `__cause__`:

```python
import anthropic

client = anthropic.Anthropic()
try:
    client.messages.create(
        max_tokens=1024,
        messages=[{"role": "user", "content": "Hello, Claude"}],
        model="claude-opus-5-6",
    )
except anthropic.APITimeoutError:
    print("request timed out")
except anthropic.APIConnectionError as e:
    print("could not connect:", e.__cause__)
```